When a classifier gives no answer on a pull request, there are two places to look, in order. First find out what state every run is in and why the answer is absent; second, read the title on the **Claude Approvals** check. Claude Approvals is the GitHub check that shows whose approval a pull request still needs. The run states and reasons for the first step are in Claude's comment on the pull request, under **Classifier results**.